**Q: So the Zoom Windows Meeting SDK hands me some list pointer when people's audio changes, and I'm not sure how to get at who changed and what they changed to. How do I read it?**

That list arrives in `onUserAudioStatusChange` as an `IList<IUserAudioStatus*>*`. The Zoom plugin's example returns early when the pointer is null. Otherwise it gets the length from `GetCount()` and fetches each entry with `GetItem(i)`. Every entry is an `IUserAudioStatus`, where `GetUserId()` gives the user and `GetStatus()` gives an `AudioStatus` value.

```cpp
void AudioEventListener::onUserAudioStatusChange(IList<IUserAudioStatus*>* lstAudioStatusChange) {
    if (!lstAudioStatusChange) return;

    int count = lstAudioStatusChange->GetCount();
    for (int i = 0; i < count; i++) {
        IUserAudioStatus* audioStatus = lstAudioStatusChange->GetItem(i);
        unsigned int userId = audioStatus->GetUserId();
        AudioStatus status = audioStatus->GetStatus();
    }
}
```